**Q: I'm writing the fetch loop for the Compliance API's cloud session list. What order do rows arrive in, how big can a page be, and how do I know I'm finished?**

For `GET /v1/compliance/apps/sessions/remote` (Claude Enterprise only), the default is `order_by=created_at`, which sorts newest first. The `limit` parameter caps each response at 100 sessions by default and accepts up to 500.

Paging uses tokens. Read `next_page` from the response and send it as the `page` query parameter on the following request. The loop ends when `next_page` is `null`.

```bash
curl -sS -G "https://api.anthropic.com/v1/compliance/apps/sessions/remote" \
  -H "x-api-key: $ANTHROPIC_COMPLIANCE_ACCESS_KEY" \
  -H "anthropic-version: 2026-10-21" \
  --data-urlencode "limit=500" \
  --data-urlencode "page=page_AAEfMk93cXpYdGxrZXk"
```